**With Enterprise Frontier Safeguards there's zero retention at Anthropic, so surely misuse monitoring disappears too?**

It doesn't disappear. Automated safety monitoring still runs under Enterprise Frontier Safeguards (EFS), a beta offering. The term means automated systems that examine many requests together and look for patterns of misuse.

EFS determines two things about that monitoring. The first is where the analyzed data lives: the systems work on data stored in your own cloud account. The second is who follows up: your team, not Anthropic's, reviews whatever the systems find. No person sees your content during the automated step. Plan to assign people at your organization to handle those findings.